**I want my Claude Agent SDK agent to talk to GitHub through MCP only, with no shelling out to `gh`. I've set `allowed_tools=["mcp__github"]`. Is that enough?**

It isn't. With that setting alone, the agent still has access to Bash and could run the `gh` CLI instead of calling the GitHub MCP (Model Context Protocol) server's tools, since `allowed_tools` governs permission prompting rather than availability. The Claude Cookbook observability agent notebook (September 12, 2025, Python) closes that route by adding `disallowed_tools` to `ClaudeAgentOptions`:

```python
allowed_tools=["mcp__github"],
disallowed_tools=["Bash", "Agent", "WebSearch", "WebFetch"],
```

Blocking `Bash` removes the path to `gh`. `Agent` is the subagent tool, which was named `Task` before claude-agent-sdk 0.2. `WebSearch` and `WebFetch` are the web tools.